`max_list_cost.amount` is the field of a Claude Managed Agents (beta) session `budget` that states the spending cap. Its value is a whole number of US cents written as a string. The string `"125"` therefore means $1.25 USD, and `"500"` means $5. The API takes a string rather than a number so that no floating-point rounding is ever applied to the cap. A $1.25 cap is written like this in Python:

```python
"max_list_cost": {"amount": "125", "currency": "USD"}
```